Five needs map to five Anthropic products. Thinking through a problem in conversation points to Claude, and delegating a task to collect later points to Claude Cowork. Writing and shipping software is the job of Claude Code, shared team work in Slack belongs to Claude Tag, and adding Claude to a product calls for Claude Platform. Learning material on every one of these five is available in one place, Claude Academy, which Anthropic's education team offers at no cost.